`roles/claude.user` should be the only role of the identity behind a credentials file on an SSH host or a helper script's token, when Claude Desktop runs Code sessions over SSH with Claude Models on Google Cloud (Anthropic managed). A dedicated service account fits. A file or token from a user's gcloud sign-in is a poorer choice because it also carries that user's other Google Cloud permissions. Even the narrow identity can read and change resources in every workspace in the project. Claude Desktop uses the helper script's identity for sessions on the device as well.